The Mitratech Legal plugin for Claude can add to and change data in Mitratech TeamConnect as well as look it up. According to its Claude marketplace listing, the plugin lets Claude prepare a new matter from a document, with a complaint and a demand letter given as examples. The listing also says that Claude can create records and update fields.